**What is the Raindrop plugin in the Claude marketplace?**

Raindrop is listed in the Claude marketplace at claude.com/marketplace/plugins/raindrop-ai under the tagline "Monitor your Agent". What it supplies is an MCP server, a set of tools that a coding assistant can call. According to Raindrop, this server puts your whole Raindrop org in your coding assistant. In practice, Raindrop says that means you can either query your Raindrop data yourself or pass an investigation to Raindrop Triage, the company's investigator for AI applications. The marketplace listing has an "Add to Claude" link and names the server's tools, among them `create_signal`, `create_eval` and `create_dashboard`.